Asking the SPIRE Agent for a new JWT-SVID identity token ahead of every exchange lets a Python workload authenticate to the Claude API with an unexpired token and no spiffe-helper. The agent socket address comes from `SPIFFE_ENDPOINT_SOCKET`, and `audience` takes a set of strings. Wrap the fetch in a function and hand it, with the four IDs, to the Anthropic Python SDK class built for this, `WorkloadIdentityCredentials`:

```python
import os
import anthropic
from anthropic import WorkloadIdentityCredentials
from spiffe import JwtSource

AUDIENCE = "https://api.anthropic.com"
jwt_source = JwtSource()


def fetch_jwt_svid() -> str:
    svid = jwt_source.fetch_svid(audience={AUDIENCE})
    return svid.token


credentials = WorkloadIdentityCredentials(
    identity_token_provider=fetch_jwt_svid,
    federation_rule_id=os.environ["ANTHROPIC_FEDERATION_RULE_ID"],
    organization_id=os.environ["ANTHROPIC_ORGANIZATION_ID"],
    service_account_id=os.environ["ANTHROPIC_SERVICE_ACCOUNT_ID"],
    workspace_id=os.environ.get("ANTHROPIC_WORKSPACE_ID"),
)
client = anthropic.Anthropic(credentials=credentials)
```